**Matching a family of headers with `*`**

To cover several headers that share a beginning, you can write a prefix with a trailing `*`, such as `X-HTTP-Method*`. Among the redact and strip settings of Claude Code's self-hosted Agent Proxy, that shorthand works only in `SELF_HOSTED_AGENT_PROXY_STRIP_HEADERS`, which removes headers from requests. The redact settings, which mask values in Anthropic's request check, need complete names, so `SELF_HOSTED_AGENT_PROXY_REDACT_HEADERS` and `SELF_HOSTED_AGENT_PROXY_REDACT_QUERY_KEYS` must spell each one out. All three separate names with commas, as in `Cookie,X-Api-Key`, and a single name such as `api_key` is also valid.